# Omitted, null or always there: modeling Inference hooks fields

A typed model for an Inference hooks AI security server (the service that returns allow or deny verdicts for a Claude Enterprise organization) has to express "no value" in more than one way, because the frames do.

**Omitted, never `null`.** The `tool_info` object on each `tool_use` block of a tool call frame drops any field that is unknown or doesn't apply. Only `type` is guaranteed, so this is valid and complete:

```json
{"type": "client"}
```

Model `type` as an open string. New values might appear, with no other field to count on, and the server should respond to them with a verdict instead of an error.

**Nullable.** File frames, sent under the beta file checks feature, use `null` in two places worth noting. `file.size_bytes` is an integer or `null`, the latter when Anthropic doesn't know the size as it sends the frame. A number there can be one the caller reported. `session_id` is `null` where no session exists. Otherwise it is the conversation identifier the app sent, which establishes neither that the conversation is real nor that it is the uploading member's, so keep it out of rules.

**A fallback value.** `file.media_type` is a string even when the type is unknown. Anthropic reads it from the file's bytes where it can and otherwise uses the caller's claim. If neither yields a type, the value is `application/octet-stream`.

**Always present.** `file.content` and `file.sensitivity_labels` are required objects. A withheld file is described inside `content`, as when **Send file content** is off:

```json
{"type": "not_sent", "reason": "not_enabled"}
```

In that case `sensitivity_labels` still reports the outcome of Anthropic's search for labels, for example a `type` of `found` with a `labels` list of `mip` entries holding `label_id` and `entra_tenant_id`.